**Code review: a compaction request derived from an agent turn**

The change under review adds on-demand compaction (Claude API, beta `compact-2026-09-04`), which summarizes earlier messages into one signed `compaction` block. The author clones the previous request and sends it with these fields among others:

```json
{
  "compaction": {"type": "summarize"},
  "max_tokens": 16000,
  "tool_choice": {"type": "any"},
  "stop_sequences": ["END"]
}
```

The handler then treats every 200 response as a finished summary. The author also supplies custom `instructions` reading "Focus on open bugs."

**Comment 1: two inherited fields cause a rejection.** A `tool_choice` of type `any` or `tool` is not accepted on a compaction request, and neither is `stop_sequences`. Strip both from the clone. Strip `output_config.format` as well if the agent ever sets it, since the API refuses it for compaction too.

**Comment 2: a 200 does not prove a summary exists.** Success looks like `stop_reason: "compaction"` with the signed block as the only content. When no summary could be produced, the status is also 200, `content` is empty, and `stop_reason` comes from the summarization call. Branch on `stop_reason` before touching the history.

**Comment 3: the instructions are incomplete.** Custom `instructions` are not appended to the server's summarization prompt. They substitute for all of it. The text should add a request for text only and no tool call. Sending a blank value is equivalent to leaving the field out.

**Comment 4: what the summarizer sees.** Custom wording does not narrow its input. It reads the entire conversation, including earlier thinking, in either case. Threshold compaction with custom instructions behaves differently on models with preserved thinking, because it omits earlier thinking.